Two trainees at a crossword-clue generator company disagree about the layout of a speed write-up. Their product calls the Claude API, and they have just weighed many latency changes against each other on an eval, with an approved budget. One wants a fresh format; the other wants to reuse the team's ordinary latency-optimization report untouched.

The measured latency search settles it between them. Its report keeps the skeleton of the standard latency-optimization report and adds two sections. The first, "the rules written beforehand", holds the decision rules set down in advance, together with the budget approved and the amount spent. The second, "combinations by configurations", covers sets of changes switched on together and tried on the best configurations, where a configuration is one mix of model, effort and thinking. It lists what the first pass dropped, on what number, and what was left out.